**Is granting Claude workspace access a two-step thing, add the person and then set a role?**

One Admin API call does both. In the Anthropic Python SDK, `members.add` takes the workspace ID as its positional argument, with the organization member's user ID and the role as keyword arguments:

```python
import anthropic

client = anthropic.Anthropic()

member = client.organization.workspaces.members.add(
    "wrkspc_01JwQvzr7rXLA5AGx3HKfFUJ",
    user_id="user_01WxYzAbCdEfGhJkMnPqRsTu",
    workspace_role="workspace_developer",
)
print(member.user_id, member.workspace_role)
```

The member object that comes back holds `user_id` and `workspace_role`. Use Admin API credentials, for example an `org:admin` access token in `ANTHROPIC_AUTH_TOKEN` with `ANTHROPIC_API_KEY` unset, since the SDK sends the API key when both are present.